Devon, an Owner of his school district's Claude organization, wants to decide whether staff can privately message Claude in Slack before the rollout. He finds the right row in the admin settings, but its button won't respond, and he wonders whether his role is wrong.

In Claude Tag, the **Allow direct messages** toggle sits behind **Edit** on the **Direct messages** row at `claude.ai/admin-settings/claude-tag`. That **Edit** control is unavailable while **Enable Claude Tag in Slack**, the switch on the same page, is off. Devon's district has that switch off, which explains the dead button.

Once **Enable Claude Tag in Slack** is on, he selects **Edit** on the **Direct messages** row and turns **Allow direct messages** on or off in the dialog. The change saves as soon as he flips the toggle. It covers both one-to-one DMs and group DMs.